**Experienced React dev here. Which component handles artifacts in the hillclimb eval viewer, and how do I ship a change to it?**

The component is `ArtifactView`, in `report/frontend/atoms.jsx`. Edit it when your flow needs something the prebuilt `/claude-api hillclimb` viewer doesn't cover, then rebuild by running `frontend/scripts/build.sh`. One catch: these frontend sources are not extracted with the claude-api skill, so having the skill doesn't put them on your disk. Check first whether you need the edit at all. The full viewer already displays `image`, `svg`, `html`, `pdf`, `json` and `text` attachments in place, and it shows every other kind, docx and pptx under `file` included, as a download chip.